A freight-tracking company lets Claude reach its internal shipment database through an MCP tunnel in Claude Enterprise. One morning, the platform engineer learns that a backup containing both the tunnel's connect token and a certificate's private key was copied by a stranger. Her first idea is to swap the token and carry on.

That combination is dangerous. Someone holding the connect token together with a certificate's private key from the tunnel stack, the software that the company runs for the tunnel, can operate a proxy that Anthropic trusts. Through that proxy, the intruder can read the organization's requests.

Claude Enterprise therefore has a compromise response for MCP tunnels, which takes the tunnel out of service and replaces it. An Owner archives the tunnel, the engineer stops the stack after that, and the connectors are added again afterward with new URLs.